An astronomy club's observation-planning agent has its heart set on Claude Mythos 5.1 as the model that steers a quicker Claude Sonnet 5.6. The volunteer developer has access to both the Claude API and Claude Platform on AWS, and hasn't decided between the Messages API and Claude Managed Agents.

The steering role is the advisor, a beta feature in which a faster executor model consults a higher-intelligence model mid-generation. The platform choice matters here, while the API choice doesn't affect model support. The Claude API lists the advisor for Claude Mythos 5.2, Claude Mythos 5.1, Claude Mythos 5 and Claude Mythos Preview, on both the Messages API and Managed Agents. Claude Platform on AWS lists no Mythos model on either API. Keeping Claude Mythos 5.1 points to the Claude API. On AWS, the developer would choose a listed advisor such as Claude Fable 5.1.